Effort is the Claude Platform control over how many tokens Claude spends on a response. It lets a developer trade depth for speed and cost while staying on one model. Effort also changes how readily and how deeply Claude thinks, that is, reasons before answering. Raising it helps when answers are shallow, and lowering it helps when routine requests cost too much or take too long. In Managed Agents, effort is set on the agent's model.